Each quarter, a finance team's internal assistant turns raw numbers into an analysis, a spreadsheet, a slide deck, and a written memo. The developer maintaining it on Claude Opus 4.8 wants deliverables that analysts can circulate with little rework, and wants the assistant to stick to what was requested.

Claude Fable 5 suits this job, because enterprise workflows are among its improvements over Claude Opus 4.8. It follows instructions, stays in scope, and produces professional-grade output on financial analysis, spreadsheets, slides, and documents, which covers all four of the team's deliverables. The developer can move the quarterly workflow to Claude Fable 5 and state the scope of each deliverable in the prompt. On Claude Fable 5, a brief instruction is enough to steer most behaviors, so the prompt need not list every behavior by name.